Claude for Google Workspace, the extension that adds a Claude sidebar to Google Docs, Sheets, and Slides, is in beta. Five Claude plans include it: Pro, Max, Ultra, Team, and Enterprise. A qualifying plan is only one of two requirements. The user also needs a Google account that is permitted to install Google Workspace Marketplace apps, because the extension is installed from its Marketplace listing.